**Am I right that the Didit MCP server handles investigations and account figures too, not only the verifications themselves?**

Yes. On the investigation side, Didit's listing in the Claude marketplace says that users can run investigations across cases, blocklists and review queues. On the account side, it says that they can track billing, credit balance and live conversion rates. The Didit MCP server is the component that gives Claude access to Didit's identity and fraud stack, so these tasks are requested in natural language, like the identity checks and the fraud screening.